A script that sets member roles through Anthropic's Admin API has to account for the type of organization it targets. Role names from Claude Console, such as `developer`, `billing` or `claude_code_user`, belong to a set that Claude Enterprise organizations do not share. When the target is an Enterprise organization on claude.ai, programmatic assignment is limited to two values: `managed` and `user`.